Settings > Usage lets a member on a usage-based Claude Enterprise seat look at their own usage, and looking has no side effects: the member's limits, plan, and billing remain as they were. The page shows only that member's data, but the member may not be the only person who can see it, because the organization's admins may also see the member's usage in analytics and spend reports.